A clear label does not make a made-up book acceptable to save: sample, stand-in or illustrative positions may not be written to the analytics platform under any name. What can be written is limited to the household's Step 1 holdings plus a proxy or exclusion that the advisor named for an unresolved position. If no holdings of the household's own are in hand, there is nothing to build from. Anthropic's Claude for Financial Advisors plugin gives Claude this rule in its portfolio-rebalance-review skill.